**How to define an image zoom tool with `@beta_tool` (Anthropic Python SDK)**

The `@beta_tool` decorator turns a Python function into a tool for Claude. It derives the tool's schema from the function's signature and docstring, so both need care. These steps follow the Claude Cookbook zoom-tool notebook of November 22, 2025.

1. Import the decorator with `from anthropic import beta_tool`.
2. Write a typed signature: four integer pixel coordinates, plus `image_index`, which defaults to 0.
3. Say in the docstring when the tool is useful and what it returns, and describe every parameter under `Args:`.
4. Check `image_index` and return an error text block if no such image exists.

```python
from anthropic import beta_tool

@beta_tool
def zoom(x1: int, y1: int, x2: int, y2: int, image_index: int = 0) -> list:
    """Zoom into a rectangular region of an image to see it magnified.

    Use this whenever text, numbers, lines, or details are too small to read
    confidently in the full view. The region is cropped from the image's
    full-resolution original and scaled up to fill the image budget, so
    small elements become much easier to read. Coordinates are absolute
    pixels in the image as you see it, origin at the top-left corner.
    Zoom again on the result for even finer detail.

    Args:
        x1: Left edge of the region in pixels (origin is the image's top-left corner).
        y1: Top edge of the region in pixels.
        x2: Right edge of the region in pixels (must be greater than x1).
        y2: Bottom edge of the region in pixels (must be greater than y1).
        image_index: Which image to zoom into (0 for the first image, 1 for the second).
    """
    if not 0 <= image_index < len(originals):
        return [{"type": "text", "text": f"Error: image_index {image_index} is out of range"}]
    return handle_zoom(originals[image_index], views[image_index].size, x1, y1, x2, y2)
```

Here `originals` holds the full-resolution images, `views` holds the resized copies sent to Claude, and `handle_zoom()` is the notebook's helper that crops and enlarges a region. The coordinates are absolute pixels in the image as Claude sees it, and a valid rectangle has `x2` greater than `x1` and `y2` greater than `y1`. Because of `image_index`, one tool serves a conversation with several images: 0 selects the first and 1 the second.